# How to Fix Setup Problems with the QuickDesign Connector in claude.ai

QuickDesign, a service for generating AI images, videos and ads, runs a remote MCP server at `https://app.quickdesign.io/api/mcp`. A claude.ai user adds it as a custom connector under Settings → Connectors and approves an OAuth consent screen, after which `quickdesign_*` tools become callable from new chats. The quickdesign skill in the anthropics/claude-plugins-community repository lists likely causes and fixes for the ways this setup goes wrong.

1. **Check the claude.ai plan if the connector never appears.** According to the skill, custom connectors are plan-gated on claude.ai (Pro/Max/Team). A free-tier user should use QuickDesign's CLI path instead, which is the `quickdesign` command-line binary:

```bash
npm install -g @quickdesign/cli
quickdesign init
```

2. **Check the browser if authorization fails.** The message "Connector failed to authorize" likely means that the browser blocked the popup or third-party cookies. Allow popups for claude.ai, or try an Incognito window.

3. **Re-add the connector if the tools are missing.** When the connection has been made but QuickDesign's tools do not show up, the skill points to a stale connector cache as the likely cause. Remove the connector, then add it again.

Removal has a second use. Taking the connector out of claude.ai is one of two ways a user can revoke the tokens that QuickDesign's MCP OAuth flow issued; the other is QuickDesign account settings. Both are available at any time.